**A pull request that stays blocked after its approval check passes**

If a GitHub pull request still can't merge although its **Claude Approvals** check has passed, the branch's required approvals number may be above one. GitHub counts approvals differently from the policy: it ignores an author filling a seat and `@claude approve` comments. On branches where the check is required, keep GitHub's requirement at one approval or fewer, and express the need for additional people through `seats` in the Claude Approvals policy.